A domain list on `web_fetch`, such as `allowed_domains`, limits that tool in Claude Managed Agents (beta) and places no limit on `bash`. The `bash` tool runs any command in the sandbox, including requests to hosts the environment allows. To restrict those requests, limit the network too: set the environment's `networking.type` to `limited` and put only the hosts the agent needs in `allowed_hosts`. An agent with both tools enabled needs the domain list and the network limit together.